**Q: My GPU isn't very big and scvi-tools keeps dying with "CUDA out of memory". What should I change, and what comes first?**

The error means that the model or the batch doesn't fit in GPU memory. The scvi-tools troubleshooting guide in Anthropic's bio-research plugin gives five fixes to try in order: reduce the batch size from its default of 128, use a smaller model, subset to fewer highly variable genes, clear the GPU cache between models, and finally train on CPU if the GPU is too small.

```python
# 1. Reduce batch size
model.train(batch_size=64)

# 2. Smaller architecture
model = scvi.model.SCVI(adata, n_latent=10, n_layers=1)

# 3. Fewer genes
sc.pp.highly_variable_genes(adata, n_top_genes=1500)
adata = adata[:, adata.var['highly_variable']].copy()

# 4. Clear GPU cache between models
import torch
torch.cuda.empty_cache()

# 5. Use CPU
model.train(accelerator="cpu")
```